The plant manager at a job shop learns that some production records point to work orders the ERP does not hold, and she asks for them to be cleaned up automatically. The data-consolidate skill in Anthropic's Claude for Manufacturing plugin proposes no automatic fix for these Class 1 orphan records, which reference a key that does not exist on the other side at all. It treats an orphan as "a question, not a formatting problem." The skill reports the orphans with their quantities and dates, and it states which of three explanations the surrounding evidence supports: an unauthorized job, a work order deleted after the fact, or exports from different dates. It checks the date window, meaning the days each export covers, before concluding anything.